**I saw Anthropic has an article about giving up on specialized agents. What was it about?**

That is "Building agents with Agent Skills: Equipping agents for specialized work," dated January 22, 2026. In it, Anthropic explained why it stopped building specialized agents and started building skills instead. The article describes Agent Skills as organized folders of instructions, scripts, and resources, each built around a file named SKILL.md. An agent discovers these folders and loads them on demand when it has specialized work to do. In Anthropic's framing, skills package domain expertise in files that agents can access and apply, which turns general-purpose agents into knowledgeable specialists.